**Q: I'm in two Claude organizations. One has a 28-day session limit, yet I have to sign in again every week. Why?**

Your other organization most likely has a 7-day limit. When a user belongs to multiple organizations with different Shortened session length settings (the maximum time before a new sign-in is required), the shortest duration applies. You don't get a separate session per organization. A single session is used across all of them, so the most restrictive setting takes precedence. A member of one organization with a 7-day limit and another with a 28-day limit has sessions that expire after seven days, which matches what you describe.